**Which URL do token counting's ZDR and HIPAA statuses actually refer to?**

*Still learning the Claude API. I've read that token counting is "eligible" for these, but I don't know which request that means.*

It means requests to `/v1/messages/count_tokens`. That endpoint counts the input tokens in a message before you send the message to Claude, and it is the applicable endpoint for both statuses: eligible for zero data retention (ZDR), with restrictions applying to Covered Models, and eligible for HIPAA readiness.

In the Python SDK the method is `client.messages.count_tokens`:

```python
import anthropic

client = anthropic.Anthropic()

response = client.messages.count_tokens(
    model="claude-sonnet-5-6",
    messages=[{"role": "user", "content": "Name three rivers in Europe."}],
)

print(response.json())
```

You get back an `input_tokens` value. It is an estimate, so the actual count at message creation might differ by a small amount.